Each morning Owen logs in early to see what the seller posted overnight and updates his tracker by hand.

A scheduled task in Claude Cowork can take that over. He asks Claude to set one up, or opens Scheduled in the sidebar. Having already saved his diligence workflow as a custom skill named /data-room-review, he prompts:

```
Set up a scheduled task that runs daily at 7am during the diligence window: re-run /data-room-review against the connected data room, update the document index and issues list, and note what's new since yesterday at the top.
```

The index and issues list then stay current as documents arrive. One condition applies: if the task uses a folder on his computer, that computer must be on and awake, with the Claude desktop app open, so Claude can access the folder.